`MediaRecorder` timeslice blobs are the likely culprit when browser microphone audio is uploaded in chunks to Zoom Scribe and only chunk 1 transcribes normally. The partner-built Zoom plugin's Scribe troubleshooting guide (anthropics/knowledge-work-plugins) says the browser likely emitted a valid first container chunk, while later blobs were partial WebM/Opus clusters without fresh container headers. Chunk 2 onward returns empty transcript text or much weaker results, though auth and request flow look healthy. The guide advises treating browser microphone pseudo-streaming as a file-container problem first, not a Scribe-language-model problem.